**Our team swaps code snippets through a gist service all day. Does Claude Code's auto mode count that as internal?**

No, not until you say so. Auto mode replaces routine permission prompts with a classifier, and that classifier places public paste and gist services outside the trust boundary, meaning outside the set of destinations it regards as yours. The default holds until you name a service in the Internal sharing / snippet hosting entry of `autoMode.environment`. Entries are plain prose, so a line that begins "Internal sharing / snippet hosting:" and identifies the service your team uses fits the format. Add it in `~/.claude/settings.json` or managed settings, and include `"$defaults"` in the array to keep the built-in entries.